# Worked example: an unattended `claude -p` job on Claude Code 2.1.328

A team runs Claude Code from a script and updates to version 2.1.328 (November 19, 2026). The job starts like this:

```bash
CLAUDE_CODE_FORK_SUBAGENT=0 claude -p "Find and fix the failing tests"
```

**The time limit.** Suppose a background subagent starts two subagents of its own. Because `CLAUDE_CODE_FORK_SUBAGENT=0` is set, it waits for them by default, a change that the release also made in the Agent SDK, desktop and VS Code. `claude -p` counts all three against a single 10-minute wait. The chain needs longer, so the team raises `CLAUDE_CODE_PRINT_BG_WAIT_CEILING_MS`.

**The message that never arrived.** Another session sends the job a message, and it is held. The team finds the explanation on stderr: the release improved `claude -p` text output to say when a message from another session is held or dropped, and how to allow it. Two related notices arrived as well. One warns when a message from a session that skips permission prompts may be held and dropped by a cloud session. The other, in VS Code, reports a held message and links to the settings file that can allow it.

**The second run.** A hook deferred a tool call, and the script later uses `claude -p --resume`. The team does not want that call to run, so it uses `CLAUDE_CODE_DISABLE_DEFERRED_TOOL_RESUME`, new in this release, which covers `--continue` too.

**The review.** A developer then runs `/code-review`. On most models it reports only bugs and CLAUDE.md violations and marks each finding Important, Pre-existing or Nit. The release also made each summary close with a suggested fix. Cleanups come from `/simplify`. This time the list reads "Code review found no issues."